Hana runs data tooling for a museum. Her cataloguing instructions are scattered: the main write-up sits in `docs/`, a list of material codes is in `reference/`, and two templates are on her desktop. She wants to upload all of it to Claude as one package and wonders whether she can attach the files from where they are.

She has to reorganize first. The Claude API's Create Skill endpoint (`POST /v1/skills`, in beta) sets two rules for the files sent in its `files[]` parameter. All of them must be in the same top-level directory, and that directory must have a `SKILL.md` file at its root. Hana makes one directory, say `cataloguing/`, puts `SKILL.md` directly inside it instead of in a subfolder, moves the codes and templates under the same directory, and uploads that set.